**The `actor` object in Claude for Government Compliance API events**

`actor` identifies who performed the action recorded in a Claude for Government Compliance API event. Its `type` has one of two values. `user_actor` is a person acting through the product or admin portal. `anthropic_actor` is an action performed by Anthropic personnel or systems on the organization's behalf, such as initial provisioning, and it includes no individual identity.

```json
"actor": {
  "type": "user_actor",
  "user_id": "usr_00000000-0000-0000-0000-000000000000",
  "email_address": "person@agency.example.com"
}
```